**The Attendee Actions tag of the Zoom Events API**

Attendee Actions is a tag of four operations in the Zoom Events API, according to the Events reference in the partner-built Zoom plugin of Anthropic's `knowledge-work-plugins` repository. It offers a list call and an update call at two levels, the whole event and a single session:

```
GET   /zoom_events/events/{eventId}/attendee_action                       ListEventAttendeeActions
PATCH /zoom_events/events/{eventId}/attendee_action                       UpdateEventAttendeeActions
GET   /zoom_events/events/{eventId}/sessions/{sessionId}/attendee_action  ListSessionAttendeeActions
PATCH /zoom_events/events/{eventId}/sessions/{sessionId}/attendee_action  UpdateSessionAttendeeActions
```

GET lists the actions and PATCH updates them.